"What secret do I give the proxy so that it can call the models for us?" asks Tomás, a cloud engineer at an insurance firm who is putting a shared server between Claude Code and the company's model provider.

In an LLM gateway rollout for Claude Code, that secret is the provider credential: the credential that the gateway uses when it forwards requests upstream. Its form depends on where the requests go:

- For the Anthropic API, it is an API key from the Claude Console.
- For a cloud provider, meaning Amazon Bedrock, Google Cloud's Agent Platform, or Microsoft Foundry, it is cloud credentials with model access.

Tomás's firm uses Amazon Bedrock, so he needs cloud credentials that have model access. He configures them on the gateway, and they never appear in the commands that clients run.